After moving to Anthropic Java SDK 2.0.0, Kofi, who writes a desktop tool for a small design agency, found two problems with his manual paging loop. The method he used to fetch the following page no longer existed, and once he renamed it, the loop threw an exception at the end of the list.

In 2.0.0 (2025-05-22), `getNextPage` became `nextPage()` and `getNextPageParams` became `nextPageParams()`. Both new methods return non-optional types, so they have no empty value to signal the end. They throw when getting another page is impossible. The fix is to ask `hasNextPage()` first:

```java
while (page.hasNextPage()) {
    page = page.nextPage();
}
```

The same check belongs in front of any call to `nextPageParams()`.